An engineering lead has inherited a large codebase and needs a change carried through hundreds of modules. The job looks too big for one conversation with an assistant, and he would like it split among many workers while he gets on with other things.

Claude Code, Anthropic's agentic coding tool, introduced dynamic workflows for this kind of job in version 2.1.154. The user asks Claude to create a workflow, and it orchestrates the work across tens to hundreds of agents in the background. The changelog gives the purpose as letting users take on larger, more complex tasks.

The lead describes the change and asks Claude to create a workflow for it. To view his runs afterwards, he types:

```
/workflows
```